Rosa, a marketing coordinator, mentions `@Claude` in her team's Slack channel every day and gets answers. When she opens a private one-to-one conversation with Claude, it tells her the account lacks access, and she wonders why the same assistant treats her differently.

The two paths in Claude Tag, which puts Claude in Slack, follow different rules. A one-to-one DM runs on Rosa's own claude.ai account, so she needs a qualifying seat. A seat that includes Claude Code qualifies. On the Enterprise plan, Cowork access on a **Standard** seat or on a usage-based **Chat** seat also qualifies. Mentioning `@Claude` in a channel doesn't depend on the sender's seat, which is why her channel requests work. Until an admin assigns her one of those seats, Rosa can keep asking in the channel.